Safety Case responses in Enterprise Frontier Safeguards (beta) can be delivered in two ways. One is to write a response file to the bucket that holds your Safety Cases. The other is to send a single request to the Safety Cases API, which is in beta and available on select platforms. Pick one method for each Safety Case, because the first response is the one that Anthropic counts.